Your team's norms and workflows are context that Claude lacks until your prompt supplies it. If release notes at your company follow a house style, for example, describe that style exactly when asking a current Claude model (Claude 4.6 or later, or Claude Haiku 4.5) to write them, since results improve as the explanation gets more precise. Anthropic sums this up in its "Be clear and direct" principle with a comparison: treat Claude as a brilliant but new employee.